**Getting Claude to reach a hosted MCP server from a Go backend**

*Our support team's tools live on a hosted MCP server. What does the Claude API offer for using them from Go, and what is the minimum a request needs?*

The feature is the MCP connector, which is in beta. One call to `client.Beta.Messages.New` in the Anthropic Go SDK has to carry two pieces together. `MCPServers` declares the server by URL and name. A `BetaMCPToolsetParam` entry in `Tools` names that same server. Either piece without the other is incomplete.

```go
response, err := client.Beta.Messages.New(ctx, anthropic.BetaMessageNewParams{
    Model:     "claude-opus-5-6",
    MaxTokens: 16000,
    Betas:     []anthropic.AnthropicBeta{anthropic.AnthropicBetaMCPClient2025_11_20},
    MCPServers: []anthropic.BetaRequestMCPServerURLDefinitionParam{
        {URL: "https://mcp.example.com/mcp", Name: "support"},
    },
    Tools: []anthropic.BetaToolUnionParam{
        {OfMCPToolset: &anthropic.BetaMCPToolsetParam{MCPServerName: "support"}},
    },
    Messages: []anthropic.BetaMessageParam{
        anthropic.NewBetaUserMessage(anthropic.NewBetaTextBlock("List my open tickets")),
    },
})
```